Upgrading from Claude Max to Claude Ultra raises the included monthly Claude API credit from $100 USD to $200 USD. The subscriber receives prorated API credits right away, followed by $200 USD each billing cycle. Subscriptions through Google Play have different timing: the $200 USD credit arrives later, by the next renewal at the latest.